**Q: New to this. What do I need to set up before the Find Your Great connector is any use in Claude?**

Two things are required: a Find Your Great account and at least one connected work integration. Find Your Great is a product that turns your existing work into a record of what you accomplished, and it connects to Slack, GitHub, Linear and your meetings. The integration matters because the connector's tools read the activity that those integrations capture, so an account alone does not meet the requirement. When you authorize the connector, you also choose on the consent screen which scopes, or categories of data, Claude may read.